Travelers who want to compare flight routes and prices across several airlines from inside Claude can add a plugin from the Claude marketplace on claude.com for that purpose. According to its listing, the plugin also helps users find alternatives, among them combinations of flights from more than one airline, and then choose whichever suits their schedule and spending limit. The plugin is called GoVola.